**Q: Where does the LSEG Financial Analytics Plugin actually get its data from, and how broad is the coverage?**

The plugin connects to the LFA MCP Server, which gives access to LSEG financial data and analytics over MCP (Model Context Protocol). The server spans nine domains: Bond Pricing, FX Pricing, Curves, Swaps, Options, Volatility, Quantitative Analytics, Time Series and YieldBook. Anyone who needs the individual tools can find the complete tool reference in the plugin's CONNECTORS.md file. The plugin itself is under `plugins/partner-built/lseg` in Anthropic's anthropics/financial-services repository.